For pricing, registration requirements and domain checks, an AI agent has `get_pricing`, `get_registration_requirements` and `check_domain`. For domains, balance and API settings, it has `list_domains`, `get_domain`, `get_balance` and `get_api_settings`. Together with `ping` and `list_marketplace`, these are lookup and account tools of the official Porkbun MCP server, the Porkbun plugin in the Claude marketplace.